**InvokeModel and background compaction**

InvokeModel is the API through which Amazon Bedrock (bedrock-runtime) offers background compaction, the Claude beta feature that runs a summary request while the conversation continues on its full history. On this platform, the required beta value `compact-2026-09-04` is sent in the request body. Supported models there include Claude Opus 5.6, Claude Sonnet 5.6, and Claude Haiku 5.5.